Review and testing become the bottleneck once AI speeds up code generation, and Medgate's pilot addressed this with a rule set by the consultancy OWT: no pull request in a pilot project could merge without AI-enhanced review. Each one was checked by Claude Code for security vulnerabilities, code quality, medical device regulations and data privacy compliance. Anthropic's case study on the telemedicine company says that potential problems such as performance issues and data protection violations were caught before they reached production.